**The competitor comparison I got from Claude Cowork is fine but kind of generic. We pitch to very different buyers. How do I get it aimed at one of them?**

Name the audience in your prompt. Adding a phrase such as "for an enterprise security buyer" or "for a mid-market ops lead" shifts the win/lose framing toward what that particular buyer cares about. The phrase fits directly into the request:

```text
Build a structured comparison for a mid-market ops lead: where we win, where they win, and where it's a draw.
```

Swap in the other phrase when the deck is meant for an enterprise security buyer, and the framing moves to that buyer's concerns.